# How the target model changes a /claude-api migrate run

Some edits made by `/claude-api migrate`, the model-migration subcommand of the `claude-api` skill, depend on which Claude model the code is moving to. The table compares two common destinations.

| Topic | Claude Opus 4.8 or Claude Opus 4.7 | Claude Opus 5 |
| --- | --- | --- |
| Suggested starting `output_config.effort` | `xhigh` for coding and agentic use cases | `high`, the model's default |
| On the fallback setup list | No | Yes |

**Effort.** The skill calls this step effort calibration. Both values are recommended starting points, and the `xhigh` recommendation is tied to coding and agentic work.

**Parameters removed for Claude Opus 4.8 and 4.7.** `temperature`, `top_p` and `top_k` are taken out of requests as a breaking parameter change.

**A silent default on Claude Opus 4.8 and 4.7.** Thinking summarization requires opting back in on these two models. When an application surfaces reasoning to its users, the skill sets `thinking.display: "summarized"`.

**Fallback setup.** A refused request is one whose response has `stop_reason: "refusal"`. The skill adds code that retries such requests, using server-side fallback (typically `fallbacks: "default"`), the SDK middleware or a fallback credit, for these targets:

- Claude Fable 5.2, Claude Fable 5.1 and Claude Fable 5
- Claude Opus 5.6, Claude Opus 5.5 and Claude Opus 5
- Claude Sonnet 5.6 and Claude Sonnet 5.5

Refusal handling is a separate item from fallback setup. It inserts a check for `stop_reason: "refusal"` ahead of any read of the response content, and it brings fallback code written against earlier preview shapes up to date.